A number like `6.838607594936709` beside the vertical axis of an eval chart is a rendering bug worth catching before anyone else opens the report. In the full viewer that the claude-api skill produces with `build-report.mjs`, such a tick points to a missing formatter. The place to look is the y-axis of the Summary chart, where correct ticks are short and readable.